Volunteers at an animal shelter click "Draft adoption profile" and get a generic "Something went wrong" banner. The shelter's director unlinked its Claude organization that morning, and the app's developer wants a message that explains the cause.

The signal to catch is `user_profile_billing_not_authorized`. Once a customer's connection in Claude Platform OAuth has ended, the Claude API refuses requests that bill that customer with this error, and the connection's tokens stop working. The app can map it to a notice such as "Billing is no longer linked, ask your administrator to link it again" in place of a retry button.

There is one exception. An access token from a connection approved with the deprecated `org:billing_attribution` scope, which `billing:attribution` replaces, might work until it expires. Claude Platform OAuth is a Beta Service, and its behavior can change.